A hematology fellow helping with a trial draft needs to state how healthy a participant's blood counts and kidneys must be, and wonders whether to use a sentence or a table.

The clinical-trial-protocol skill in Anthropic's anthropics/healthcare repository allows either. For the organ function inclusion criterion, Claude lists specific values or states "Adequate organ function as defined in Table X". If the requirements are complex, it generates that table, titled "Laboratory Values for Inclusion", with 15 parameters. The hematological values are ANC (absolute neutrophil count) ≥1.5 × 10^9/L, platelets ≥100 × 10^9/L and hemoglobin ≥9 g/dL. The renal values are creatinine clearance ≥50 mL/min by Cockcroft-Gault, or serum creatinine ≤1.5 × ULN (upper limit of normal). Generated protocols are preliminary, and the skill states that professional consultation is required.